**Where to look if your browser is neither Chrome nor Edge**

Claude Code's Chrome integration also supports Chromium-based browsers such as Brave, Arc, Vivaldi, and Opera. To verify the native messaging host configuration for one of them, search the configuration directory that carries that browser's name. Brave on macOS, for instance, uses `~/Library/Application Support/BraveSoftware/Brave-Browser/NativeMessagingHosts/`. Windows gives every browser a registry key of its own, which for Brave is `HKCU\Software\BraveSoftware\Brave-Browser\NativeMessagingHosts\`. The file itself doesn't change from browser to browser: it is `com.anthropic.claude_code_browser_extension.json`, the one Chrome and Edge read too.